Access by request is the condition attached to DocuGen while it is in pilot. That statement comes from a Claude marketplace listing, which reads: "DocuGen is in pilot: access is by request." The listing belongs to a read-only plugin for Claude Code that shows a user's credit and the status and delivery facts of documentation sessions, and that plugin is called Fibtec DocuGen.